**From an empty project to a running protected MCP server in TypeScript**

Running a Model Context Protocol (MCP) server that checks OAuth tokens in TypeScript (protocol version 2026-07-28) ends with `npx tsx server.ts`, and three things must be in place first: a `server.ts` file, `"type": "module"` in `package.json`, and the dependencies. The version ranges are `^2.3.0` for `@modelcontextprotocol/server`, `^2.0.2` for `@modelcontextprotocol/express`, and `4` for Zod. `tsx` and `@types/express` are development dependencies. These commands give you the packages of the MCP TypeScript SDK authorization example:

```bash
npm install @modelcontextprotocol/server@^2.3.0 @modelcontextprotocol/express@^2.0.2 @modelcontextprotocol/node express jose zod@4
npm install --save-dev tsx @types/express
```